`_sdkManager.PreviewVideoReceived` is the C++/CLI wrapper event that the C# interop layer subscribes to in the WPF pattern of the Zoom plugin's Video SDK Windows guide (Anthropic's knowledge-work-plugins repository). The handler converts `e.Frame` with `ConvertBitmapToBitmapSource`, which turns a Bitmap into a WPF BitmapSource, and then raises the interop layer's own `PreviewVideoReceived` event with the user ID `"self"`.

```csharp
_sdkManager.PreviewVideoReceived += (sender, e) => {
    var wpfFrame = ConvertBitmapToBitmapSource(e.Frame);
    PreviewVideoReceived?.Invoke(this, new VideoFrameEventArgs(wpfFrame, "self"));
};
```